A worker for a self-hosted Claude Managed Agents environment needs a credential to reach that environment's work queue. To get one, open the environment in the Console and choose "Generate environment key". The result begins with `sk-ant-oat01-` and covers one environment's queue only. By convention it is supplied to the worker as `ANTHROPIC_ENVIRONMENT_KEY`. Workers on Claude Platform on AWS and on Claude Models on Google Cloud (Anthropic managed) authenticate differently, because a Console-generated environment key is not accepted there.